A bike-rental company's backend kicks off an agent job that plans overnight van routes for rebalancing the docks. The agent's tools run on a depot computer that is sometimes switched off. Expecting failures, the developer wrote a loop that retries job creation until the machine is back.

Claude Managed Agents (beta) makes that loop unnecessary. A self-hosted environment acts as a work queue, served by a worker process on your own infrastructure. In the Python SDK, you start a session on it like this:

```python
client = anthropic.Anthropic()

session = client.beta.sessions.create(
    agent=agent_id,
    environment_id=environment_id,
)
```

When no worker is connected at that moment, the session does not fail. It waits in the environment's queue until a worker claims it. Once the depot computer's worker is polling again, it can claim the waiting session and run the tool calls.